A software team that wants its technical debt found, sorted into categories and ranked in a systematic way can use a skill Anthropic wrote for that purpose. The skill is named `tech-debt`, and it ships as part of the Engineering plugin in the anthropics/knowledge-work-plugins repository on GitHub, at `engineering/skills/tech-debt/SKILL.md`. The plugin is installed with these commands:

```bash
claude plugin marketplace add anthropics/knowledge-work-plugins
claude plugin install engineering@knowledge-work-plugins
```